An organization that wants some of its stored Claude data encrypted with a key from its own cloud account has three key services to choose from: Azure Key Vault, Google Cloud KMS, and AWS KMS. The organization makes the key there, and Anthropic encrypts certain data at rest with it. This arrangement is called customer-managed encryption keys, abbreviated CMEK.